Teams often have workflows they run again and again, such as reviewing a pull request or deploying to staging, and they want everyone to be able to use the same version. In Claude Code, such a workflow can be packaged once and shared across the team, under a name like `/review-pr` or `/deploy-staging`. The feature for packaging repeatable, shareable workflows this way is called skills.